**Finding the commerce demo for date-bound stock or for a plain store**

Inventory tied to dates, a `present_itinerary` extension, an occupancy calendar and rate moves over a date window are demonstrated by ACME Travel, a fictional business in `examples/travel/` of Anthropic's commerce-agents repository. For an ordinary store flow of search, comparison, plans, cart, checkout and memory built on the built-in components, paired with a staff portal carrying a digest, staged restocks, listing fixes and an analysis delegate working over a SQL view, the matching demo is the fictional ACME in `examples/retail/`.